**`user.custom_tool_result` isn't always from the client**

`user.custom_tool_result` is the event that your client sends when a custom tool completes in Claude Managed Agents (beta). In a session with async tools, where the agent makes calls from scripts that it writes, two other writers exist: the server writes the event when it closes a call, and a script can send it. Timing gives only a partial answer about authorship. A result seen before you send yours isn't yours. For one seen afterward, the call ID doesn't show who wrote it.